After a spring cleanup in which her team retired old agents and workspaces, a university lab administrator named Ingrid sees that some Claude Managed Agents deployments are paused. She suspects the cleanup and wants to know which error types to check.

The `anthropic_beta_deployments` data source in the Anthropic Terraform provider (public beta) holds a failed run's error under `items.paused_reason.error.error`. Of the 14 error types there, five end in `_archived_error`:

- `agent_archived_error`
- `environment_archived_error`
- `memory_store_archived_error`
- `vault_archived_error`
- `workspace_archived_error`

Each name begins with a kind of object: agent, environment, memory store, vault or workspace. Ingrid sets the data source's `status` filter to `paused` and checks these five read-only attributes on each deployment returned.